Owen has a server file that defines a remote MCP (Model Context Protocol) server, and he wants to add one extra HTTP header for a single debugging run without editing the file. When he starts the MCP Inspector in its default browser mode with `--config` and `--header` together, the command is rejected.

The web client is stricter than the other two on this point. It rejects `--header` and `--protocol-era` (the flag that sets which protocol era to negotiate) whenever a `--catalog` or `--config` file is passed. The CLI and TUI accept these flags and apply them on top of the file's settings.

Switching clients solves Owen's problem:

```bash
mcp-inspector --tui --config ./servers.json --header "X-Debug: 1"
```

To stay in the web client, he would drop the file and name the HTTP server directly with `--server-url`.